**Compiler, runtime or API: locating a failure in Claude API TypeScript code**

A program that uses the Claude API's TypeScript SDK passes three checkpoints. The TypeScript compiler checks its types, the JavaScript runtime executes it, and the API validates the request. Each checkpoint has a characteristic failure.

**The compiler rejects `response.content[0].text`.** No request has been sent at this stage. The reply's `content` is typed as `ContentBlock[]`, a discriminated union whose members are distinguished by `.type`, and `.text` becomes accessible only once a check has narrowed the block:

```typescript
for (const block of response.content) {
  if (block.type === "text") console.log(block.text);
}
```

**The runtime throws `ReferenceError: __dirname is not defined`.** This error shows that the file is running as an ES module (ESM), where `__dirname` and `__filename` are both undefined. It tends to appear while loading a local file for a request, through `path.join(__dirname, ...)`, an expression that never belongs in an ESM `.ts` file. The repair depends on what the path is relative to. A file found from the current working directory needs only the bare relative path. A file found from the script's own location needs a directory computed from `import.meta.url`.

```typescript
fs.readFileSync("./sample.png"); // relative to the working directory
const here = path.dirname(fileURLToPath(import.meta.url)); // the script's directory
```

**The API answers 400 with `role 'system' is not supported on this model`.** The code compiled and ran, and the request arrived. Its `messages` array holds an entry with `role: "system"`, known as a mid-conversation system message, and the model named in the request is one that lacks support for the feature. No beta header is involved, since the feature uses the regular `client.messages.create` call. The request needs a model that supports it.